A platform engineer supports two business units: one connects its Claude for Office add-in through AWS, the other through an LLM gateway. Users in both report failed connections, and he needs to know where to look. The `debug` command of Anthropic's claude-for-msft-365-install plugin lists common patterns for the `Raw error:` block, the SDK or HTTP error at the end of the add-in's error paste.

For the AWS unit, `STS AssumeRoleWithWebIdentity failed` indicates that the AWS IAM OIDC provider is misconfigured or that the role trust policy is wrong, so those two settings are what he inspects.

For the gateway unit, `HTTP 401/403` from the gateway indicates a bad token or that the gateway rejected the key. His check there is the token or key being presented to the gateway.